When Claude Desktop on third-party (3P) sends access tokens, with `bearerTokenType` set to `access_token`, and the identity provider supports RFC 8707, an administrator can name the gateway or proxy as the token's audience. The name is either an https URL or, for AD FS, a relying-party identifier. Entra ID deployments skip this setting, and any change to it makes users sign in again. The attribute is `resource`, part of the `inferenceIdpOidc` object that arrived in version 2.7032.0.